**Packaging a deploy, review, or release workflow**

A procedure that gets run again and again, such as cutting a release, reviewing changes, or deploying, can be given to a Claude Agent SDK agent as a reusable workflow. The feature for this is user-invocable skills. The agent finds the skill files through its setting sources (`setting_sources` in Python, `settingSources` in TypeScript), and the `skills` option determines which skills the main agent may invoke.

```python
options = ClaudeAgentOptions(
    setting_sources=["user", "project"],
    skills="all",
)
```